**Our Java service uses Claude's threshold compaction. After a compaction the assistant seems to have lost the thread, the summary looks truncated, and the logs show only successful responses. Where should I look?**

Check `maxTokens` on the request. In threshold compaction (beta, header `compact-2026-01-12`), the request's output limit caps the summary too. When the limit is too low, the summary can be cut off or absent entirely, and the API returns no error, which would fit your clean logs. Raising the limit is the thing to try, though a low value is one possible cause rather than a certainty. The setting's spelling depends on the SDK: `maxTokens` in Java and PHP, `MaxTokens` in C# and Go, and `max_tokens` in Python.